One question settles whether a missing Enterprise Frontier Safeguards (EFS) status is a problem: did the platform remove the customer's eligibility mark? A yes means the result is normal. Consider instead a Java service that retrieves a user profile and finds `Optional.empty()` for `programs.efs` while the mark was never taken off. The same state appears as `None` in Python and Rust, `nil` in Ruby, and `null` otherwise. That unexplained case is handled by the troubleshooting procedure called "A customer has no status".